# Finding a tool's spans in Claude OpenTelemetry traces

When you want the spans for one tool in traces from the Claude API or the Anthropic SDK, the tool's name is part of the span name itself. It comes last, after a fixed name and a single space, not after a dot. For the `bash` tool, one such span is called:

```
anthropic.tool_use bash
```

Spans named with this fixed-name-plus-tool-name pattern are tool spans.